Which rung should a retry ladder start on? The developer of a choir-scheduling tool has tests that flag bad patches and plans to rerun those tasks on Claude Opus 5.5 at `high` effort, but he suspects that a stronger first try would pay for itself. Effort is the level, chosen per request, that exchanges cost for intelligence.

Anthropic's task-by-task escalation figures on its SWE-bench Pro subset compare three starting points, each followed by `high` on the failures:

- Starting at `low`: 96.4% to 97.5% solved, about $0.17 USD.
- Starting at `medium`: 96.0% to 97.1%, about $0.24 USD.
- Starting at `high`: 96.9%, $0.31 USD.

The solve rates overlap while the cost climbs, so a higher first setting brought no clear gain for Claude Opus 5.5. He can set the first pass to `low`, then confirm the pattern on his own tasks, because the benchmark is public.